**Keeping credentials away from an unexpected server**

Marisol, a QA lead, points the MCP Inspector at many half-finished MCP servers under enterprise-managed authorization (`oauth.enterpriseManaged`). A misconfigured build could name the wrong authorization server, and she does not want her client secret or key-based credential going there.

**Resource AS Expected Issuer** (`oauth.expectedIssuer`) covers this case. She enters the resource authorization server she expects, and the Inspector limits those client credentials to it.

Normally the Inspector exchanges the enterprise identity provider sign-in for an ID-JAG and then redeems it at the resource authorization server. On an issuer mismatch it stops before that exchange, so no ID-JAG is minted and no client credential is sent.

There is one side effect: while the expected issuer is set, **Skip issuer metadata validation** is ignored for that server.